Fourteen tools appear on one Claude marketplace listing for AI visibility and site audits. Seven have names that begin with "get": `get_sample_audit`, `get_ai_visibility`, `get_changes`, `get_monitoring_status`, `get_benchmark`, `get_recommendations` and `get_report`. The remaining seven are `run_audit`, `compare_competitors`, `track_site`, `untrack_site`, `list_tracked_sites`, `generate_schema` and `check_upgrade_status`. Together they make up the tool set of the Website Auditor plugin.